**Q: We updated a file in a skill on our MCP server, and now the digest check fails on the host. Can the host show a warning and carry on with the new content?**

It cannot. With the MCP Skills extension, the host does not load or use the content in any of three cases: the lookup fails, approval is denied, or verification fails. A digest mismatch is a verification failure, so the content must not be used.

Editing a file changes the manifest, the list of a skill's file URIs, SHA-256 digests and byte sizes. Recovery takes two steps. The host refreshes the skill entry with `skills/get` to pick up the current manifest, and then it obtains any required approval again.